Choosing a cache TTL, meaning how long a cache entry lives, is not possible when a Swift app calls Claude through Apple's Foundation Models framework. Neither is deciding where cache breakpoints go. The absence of these two settings does not mean that caching is absent. Prompt caching is handled automatically by Claude for Foundation Models, the package in beta that conforms Claude to the framework's `LanguageModel` protocol, and the developer has nothing to configure.